In-house legal teams that want an AI-powered productivity plugin for Claude can find one in Anthropic's GitHub repository anthropics/knowledge-work-plugins. It was designed first for Cowork, the agentic desktop application from Anthropic, and teams working in Claude Code can use it there too. The plugin is called the Legal Productivity Plugin.